# README: configuring the Claude spend exporter

This exporter copies data from the Usage and Cost Analytics API (beta) into your dashboards through the Anthropic SDK.

## What it collects

It reads two endpoints of historical organization data. Token and request counts come from `GET /v1/organizations/analytics/usage`. Amounts in USD come from `GET /v1/organizations/analytics/cost`. You choose the dimensions for each.

Run it to attribute spend to a workspace, API key, model, service tier, or the user or service account behind a request. It can also rank consumers by tokens, requests or cost, and chart usage by day, hour or minute. In a Claude Console organization, expect data similar to the Console's Usage and Cost pages.

## Credentials

Provide exactly one variable:

- `ANTHROPIC_API_KEY` for a key.
- `ANTHROPIC_AUTH_TOKEN` for an access token, with `ANTHROPIC_API_KEY` unset. If both exist, the SDK picks the key and the token goes unused. The `ant` CLI does the same.

**Admin API key.** Create a key for the exporter alone, keep it in a secrets manager and rotate it regularly. A Console Admin API key can be given a key expiration at creation, which enforces the rotation.

**Claude Enterprise.** The key must carry the `read:analytics` scope. Ask the primary owner to turn on the Analytics API in claude.ai and then create the key there. To cover a parent organization's child organizations, have the key created at the parent organization level.

## Identifying your deployment

Integrations should send a User-Agent header, which helps Anthropic understand usage patterns. Fill in your own name, version and URL:

```text
User-Agent: YourApp/1.0.0 (https://yourapp.com)
```